**Q: Our team ports the same Claude client across C#, Go and Java. In the newest SDK majors, where do I set a message's role?**

You no longer assign it to a field. The type or factory method you pick determines the role.

C# v13 names the role's class, which converts implicitly to the `MessageParam` union:

```csharp
new UserMessageParam { Content = "Hello, Claude" }
new UserMessageParam("Hello, Claude")
```

Go v2 fills one field of the union and leaves `Role` out:

```go
anthropic.MessageParam{OfAssistant: &anthropic.AssistantMessageParam{Content: blocks}}
```

Java v3 removed `MessageParam.builder()` and `toBuilder()`, so call `ofUser`, `ofAssistant` or `ofSystem`:

```java
MessageParam message = MessageParam.ofUser("Hello, Claude");
```

These are the SDK versions that send API version `2026-10-21`.